**`configs` or `execute`: picking the tool for a driver change**

A browser toolset driver (a subclass of `BetaAbstractBrowserToolset20260801`, in beta in Anthropic's Python and TypeScript SDKs) can be adjusted in two ways. The choice depends on whether you're changing the set of members, the actions that Claude can call, or the handling of each call.

**To add or remove an action, use `configs`.** Name only the members whose setting changes. In Python, for a driver class `MyBrowser` that implements `read_console`:

```python
browser = MyBrowser(
    backend, configs={"read_console": {"enabled": True}, "navigate": {"enabled": False}}
)
```

Enabling has a condition. If the class has no implementation of the member, turning it on is a configuration error. The exception is a class that overrides `execute`.

**To time calls, log them, or redact results, override `execute`** and call the parent's `execute` from inside it. In TypeScript the method takes this shape:

```typescript
protected override async execute(
  ctx: BetaToolsetCallContext,
  name: BetaBrowserMemberName,
  input: BetaBrowserMemberInput
) {
  const result = await super.execute(ctx, name, input);
  log.info(`${ctx.toolUse?.id ?? "-"} ${name}`); // log is your own logger
  return result;
}
```

Import `BetaToolsetCallContext` from `@anthropic-ai/sdk/helpers/beta/toolsets`. The other two types, `BetaBrowserMemberName` and `BetaBrowserMemberInput`, are exported by `@anthropic-ai/sdk/resources/beta`.

**Choosing `execute` can mean needing `configs` too.** The override causes the SDK to regard every member as implemented. That explains why the configuration error no longer appears for an unimplemented member, and it means any member that the driver can't serve has to be turned off with `configs`.